**`the rollout switch was saved off by an earlier session`**

This Claude Code message about mods means that a value saved by an earlier session was used, and that value may be out of date. The fix depends on where the message appeared. If `claude plugin test` printed it, start `claude` once to refresh the value, then run the command again:

```bash
claude
claude plugin test
```

If it appeared in the debug log as the reason a session refused a mod's hooks module, start Claude Code again to refresh it.